**An extra thread for the same subway line**

A transit app has agents check timetable feeds, one per line. Looking through a job afterward, the developer counts thirteen threads for twelve lines and wonders whether to add retry code or remove a duplicate.

The job was a workflow run in Claude Managed Agents (beta), meaning one execution of a program that an agent wrote to run many agents. An extra thread is consistent with the server's retry. When an agent in a run fails, the server usually runs it once more on a new thread, and the run's other agents keep working in the meantime. "Usually" matters: the second attempt doesn't happen in every case.

If the retried agent fails as well, the decision passes to the workflow program. It can handle the failure, in which case the run can still end `completed`, or it can let the failure end the run.